**What does a wait call look like in Claude's response?**

*I've handled plenty of tool loops. With async tools on the Messages API, is waiting signaled by some new block type I need to parse?*

No new block type is involved. On a model that supports async tools (Claude Opus 4.8 and newer, such as `claude-opus-5-6`), a call to the wait tool is an ordinary `tool_use` block whose `name` is `wait`. In this example its input is empty, and a text block comes first in the same assistant message:

```json
{ "role": "assistant", "content": [
  { "type": "text", "text": "The tests are running." },
  { "type": "tool_use", "id": "toolu_02", "name": "wait", "input": {} }
] }
```

The wait tool is the one you declared as `{ "type": "wait_20261101", "name": "wait" }`. Your application answers the call and does the actual waiting, leaving it unanswered until the slow work finishes.